# How to create a local scheduled task with the full-page form in Claude Code Desktop

A local scheduled task makes the Claude Code Desktop app start a session on your own machine at the times you choose. It needs Claude Desktop 1.1.5368 or later.

1. In the **Code** tab, click **Scheduled**, then **New task**. An app that still uses the earlier name labels these **Routines** and **New routine**.
2. When a menu offers **Local** and **Cloud**, choose **Local**. You land on a page headed **New local routine** or **New local scheduled task**.
3. Give the task a **Name** that none of your other tasks uses, and enter a **Description**.
4. Under **Instructions**, write what Claude should do on each run. The same box is where you pick the permission mode, the model and the folder to run in. The permission mode belongs to this task alone, and you can change it later by editing the task. Allow rules in `~/.claude/settings.json` apply to its sessions too.
5. Choose a **Schedule**. Four of the options are presets: **Hourly** fires every hour, **Daily** fires each day at a local time you pick, **Weekdays** does the same but leaves out Saturday and Sunday, and **Weekly** asks for a time and a day. **Manual** and **Custom** complete the list of six.
6. Click **Create** to reach the task's detail page. Should the button be unavailable, hover over it to learn what is missing.

You may get the **New scheduled task** dialog in place of this page. There, a task becomes local once you turn on **Only on this computer** under **Advanced settings**, and its **Trigger** card then lists just the four presets. Create the task first, then open its **Edit** form to reach **Manual** or **Custom**.

If a later run stops at a permission prompt, answer it inside that run's session.